Marina operators across a coastline use one berth-booking service, and its developer wants to answer "which rule mentions this harbor's website?" by searching the change history of Claude in Slack. Some harbors never turn up.

The search should target the `hosts` field of Claude Tag's Activity Feed events `ccr_agent_proxy_rule_created` and `ccr_agent_proxy_rule_updated`, which lists a domain entry's hosts after the change. Two conditions make a miss unreliable. A long list can be cut, in which case `hosts_truncated` is `true` and the harbor may be among the hosts left out. And if the organization uses a customer-managed encryption key, or couldn't be checked for one, `hosts` is empty whatever the change was, although the event keeps its IDs.

In either case, read the domain entry with the Claude Tag API, a beta for Claude Enterprise organizations, before reporting the harbor as missing.